A batch of Claude requests that takes 20 hours to process gains no extra time for retrieval, because the storage clock started when the batch was created. Request and response data are kept for a maximum of 29 days from that moment, and downloads stop working afterward. This is the retention rule of the Message Batches API, so a developer scheduling result collection should measure from `created_at` rather than from `ended_at`.